Events from staff laptops reach a marketing firm's internal log server, but tasks that run in the cloud and ordinary chats never appear. The systems administrator wants to know whether they can.

With Cowork's OpenTelemetry monitoring (Team and Enterprise plans), Cowork sessions in the cloud and chats in the unified Claude experience can also send events, if the collector meets the requirements for cloud sessions. It must be reachable from the public internet. Among other requirements, the **OTLP endpoint** URL must start with `https://`, contain no username or password, and use a hostname rather than an IP address. The hostname must resolve in public DNS, only to public IP addresses.

Under some compliance configurations, such as the HIPAA configuration, neither these sessions nor these chats send events. Some chats, including Incognito chats, send none either.